At a game studio on Claude Enterprise, an engineer builds a dashboard meant to show everything that happened on a developer's laptop during Claude Code work. He notices that a config file a colleague edited by hand, and never showed to Claude, appears nowhere in the transcript he retrieved.

The transcript came from the Compliance API's local session endpoints, which cover sessions that users run on their own machines while signed in with a Claude Enterprise account. Local sessions are captured only as their requests reach the Claude API. On-device activity that never reaches the API is therefore absent.

He should label the dashboard accordingly: it shows what Claude was asked to do and what it returned. User prompts, assistant text, and tool calls and results are available with a Compliance Access Key carrying `read:compliance_user_data`; a full history of the device is not.